Who hardens the sandbox, controls its egress, keeps custody of the keys and looks after the trust boundaries? In Claude Managed Agents, when the sandbox is one that the customer hosts, the answer to each part is the customer. A team planning this kind of deployment should assign those four responsibilities internally. The feature that carries this division of ownership is called self-hosted sandboxes.